Rafael inherited a shell script from a colleague at a property-management company. One line posts to `/v1/user_profiles/{user_profile_id}/action_urls` to get a link for a tenant's profile. He is porting the script to Rust and cannot find a matching method among those on the profile client.

In the Anthropic Rust SDK, action URLs have a nested beta client, `client.beta().user_profiles().action_urls()`. It has a single method, `create(ActionUrlCreateParams)`, which sends `POST /v1/user_profiles/{user_profile_id}/action_urls` and returns a `BetaUserProfileActionUrl` when awaited.

```rust
// params: ActionUrlCreateParams
// returns BetaUserProfileActionUrl
client.beta().user_profiles().action_urls().create(params).await
```

No retrieve, list or delete method exists on that client. It is also distinct from `client.beta().user_profiles().create_enrollment_url(...)`, which posts to `/v1/user_profiles/{user_profile_id}/enrollment_url` and returns `BetaUserProfileEnrollmentUrl`.